# Telling whether a new service key also created its org service

A request for a new org service key can implicitly create the org service as well. The Compliance API feed at `GET /v1/compliance/activities` shows whether that happened in the boolean `is_service_created`, on the activity of type `service_key_created`. That same record names the key in `key_name` and its owning service in `service_name`, both required. Two more fields may be missing: `scopes`, listing what the key was granted, and `service_key_id`, which can also be `null`.